# Claude Tag Bundle credentials: what they are and how a request uses them

A Claude Tag Bundle can store credentials for outside services, such as a company's billing API, so that Claude can work with those services from Slack. The Claude Tag API lets your own systems add those credentials and rotate their secrets. The API is in beta, is open only to Claude Enterprise organizations, and uses the beta header `experimental-claude-tag-2026-10-21`.

Consider a Bundle that is attached to a support channel and holds a credential for `billing.example.com`. When Claude needs that service, it runs a command such as `curl` to reach the host over HTTPS. Claude Tag permits the request and adds the authentication itself. What it adds is either the stored secret or an access token that Claude Tag obtains with that secret.

Claude Tag therefore does not hand the secret to Claude. The secret is also absent from every response of the Claude Tag API. One path remains open: Claude reads whatever the outside service sends back. If the billing service repeats the secret in a response, Claude sees it there.

Keeping the secret hidden does not limit who can put it to work. Every person who can work with Claude in a place where the Bundle is attached can have Claude use the credential. In the support channel example, anyone who can work with Claude there can ask for a call to the billing service. For that reason, the secret that you store should carry only the access that Claude needs.